**Don't I have to call the code-reviewer agent by name to get a review from the `code-quality` example plugin?**

Not in the illustration given by the standard plugin example in Anthropic's plugin-dev plugin-structure skill. There the user types a plain-language request, and the plugin's code-reviewer agent is selected automatically:

```
> Review the changes in src/api/users.js

[code-reviewer agent selected automatically]
```

The sample review is split into critical issues and suggestions, each tied to a line number with an explanation and a priority. It marks a SQL injection vulnerability on line 45 as CRITICAL, missing error handling on line 67 as HIGH, and a suggestion on line 23 to consider caching user data as MEDIUM.